**Q: Web search on the Claude API: where does my execution loop come in?**

It doesn't. Web search / fetch is a server-side tool, and server-side tools run entirely on Anthropic infrastructure. Your part is declaring the tool in `tools`. After that, Claude handles the rest, and your application has no code to write for running the search.

Code execution behaves the same way: declare it in `tools`, and the code runs in an Anthropic-hosted container. An execution loop matters for the other category, client-side tools such as bash, text editor and memory, where Anthropic defines the tool but your harness (your own code that processes Claude's tool calls) carries out each call.